Anthropic's Small Business plugin, in its "Absent is not zero" file, states that "a constrained or paginated call describes its own slice, never the whole." A paginated call returns results one page at a time, and a constrained call returns a limited subset such as the top 10. The file says totals must come from an unconstrained source, such as a balance-sheet line or a full count, or else be labelled as partial. A top-N summary is never to be presented as a book total.